# The DualEntry Plugin for Claude: An Overview

DualEntry is a plugin on the Claude marketplace, listed at claude.com/marketplace/plugins/dualentry. It lets people search, create and manage their DualEntry accounting data from inside a Claude conversation. The listing sums up the idea in one line: "Run your books without leaving the conversation."

## Scope and access

According to the listing, the plugin can both access and create financial records across a user's ledger. What a given person can reach depends on their standing in DualEntry itself, because access is governed by the user's existing DualEntry role and permissions.

## Two kinds of scheduled accounting

Two of the plugin's capabilities produce schedules, meaning plans that spread amounts over time.

The first concerns revenue. The plugin can draft revenue recognition contracts that come with automated billing and recognition schedules. Revenue recognition is the practice of deciding when income is recorded in the books. Three tools cover contracts:

- `create_contract`
- `get_contract_detail`
- `preview_contract_schedule`

The second concerns fixed assets, the long-lived items that a business owns. The plugin can capitalize them, that is, record them as assets, with full depreciation schedules. Depreciation spreads an asset's cost over its useful life. Five tools deal with the assets:

- `create_fixed_asset`
- `preview_fixed_asset_schedule`
- `get_fixed_asset_schedule`
- `patch_fixed_asset`
- `delete_fixed_asset`

A further pair, `get_depreciation_book` and `list_depreciation_books`, covers depreciation books.